**Getting better alternative orderings for a course**

Suggestions for reordering a course are more precise when they take account of the book the students are using. An instructor who teaches from one specific text can therefore improve the advice by mentioning it alongside the attached syllabus. In Claude's syllabus-mapping workflow, where Claude charts topic prerequisites in the chat, identifying the textbook is the step that sharpens the alternative-ordering guidance.